`entra_sso=1` is the manifest setting that decides whether the Claude for Office add-in attaches the user's Entra token when it calls the admin-hosted bootstrap endpoint for per-user config. When it is absent, the request carries no Authorization header and is anonymous from the add-in's side. The bootstrap command of the claude-for-msft-365-install plugin says this is fine if the endpoint sits behind network isolation, mTLS or another auth layer that the add-in doesn't see.